A Zoom Probe SDK network diagnostic that never completes calls for a look at timing settings, reachability and policy. The values set for `probeDuration` and `connectTimeout` should be reasonable. The domain, plus the optional JS and WASM URLs, should be reachable. Neither browser policies nor network policies should be blocking the paths used for probing. These checks appear in the partner-built Zoom plugin's "Probe SDK Common Issues" guide for the case where `startToDiagnose` fails to deliver its final report in the expected time.